The FreshBooks connector lets a user ask Claude to break business expenses down by category, according to the connector's listing in the Claude marketplace. The expense data comes from the user's FreshBooks account. The listing gives two reasons for the category view: to see what is driving costs, and to spot trends before they become problems.